**Merging the tools of all MCP servers into one Python list**

An AI application holds one Model Context Protocol (MCP) client per connected server, so gathering every tool means asking each client in turn. Start with an empty list, extend it with each server's tools, then hand the result to the conversation so the language model can access it. Written as pseudo-code that mirrors the MCP Python SDK, rather than as a runnable program, the steps are:

```python
available_tools = []
for client in app.mcp_clients():
    tools_response = await client.list_tools()
    available_tools.extend(tools_response.tools)
conversation.register_available_tools(available_tools)
```

The per-server fetch is the awaited `list_tools()` call, and its response exposes the tools as `.tools`.